Habit-level recommendations drawn from a user's top Claude Code and Cowork sessions can be produced by several Haiku subagents running in parallel over those sessions. This fan-out is optional, an addition to a doctor-style terminal report on where spend goes. Both the report and the optional subagent pass come from token-doctor, a skill in the Claude marketplace plugin AI Adoption.